**Whose key is it? How key ownership shapes errors in a limited Managed Agents sandbox**

Claude Managed Agents (beta, header `managed-agents-2026-04-01`) blocks certain Claude API calls when code makes them from inside a `limited` cloud sandbox. The error depends on who owns the API key: the session's organization or another organization. The published lists of failing calls are not exhaustive, so an unlisted call is not thereby guaranteed to succeed.

One group of calls is refused no matter who owns the key. It includes creating or updating agents, sessions, environments or deployments, sending session events, and running or unpausing a deployment. A key from the session's organization receives 400 for these calls. A key from another organization can receive either 400 or 403.

A key from another organization loses much more than that. Its file upload and download requests return 404. Its other Files API requests return 403, as do its Messages API, Message Batches API, Models API and similar requests. Reading is blocked too: a 403 comes back for reads of agents, sessions, environments or deployments, for requests that read or archive vaults or vault credentials, and for reads of memory stores, memories or memory versions.

By contrast, these errors leave a key from the session's organization able to read or archive agents, sessions, environments and deployments, delete sessions or environments, read or delete session resources, and read, archive or delete vaults and vault credentials.

Timing qualifies the failures above. None of them is among the errors that already apply; they reach sandboxes in stages from December 14, 2026.